An audit log of every question and answer, source-level access enforced for each user, and SOC 2 Type II are among the points grouped under "Enterprise ready" in one Claude marketplace listing. These are the listing's own claims about the product. They describe Coefficient SuperAgent, an agent that answers questions about a company's business data.